**An Owner turned on Claude in Chrome for our org and I passed `--chrome`, but Claude Code still won't use the browser. What am I missing?**

Run `/chrome` and see whether it prints this:

```text
Claude in Chrome is disabled by your organization's policy
```

That is what Claude Code reports when your organization has Zero Data Retention (ZDR) enabled for Claude Code. Under ZDR, Claude in Chrome isn't available in Claude Code at all. Neither the Owner's switch in **Organization settings > Claude in Chrome** nor the `--chrome` flag overrides it; the integration stays off in both cases.

The restriction applies to using the extension from Claude Code. You can still use the Claude in Chrome extension outside Claude Code, wherever your organization allows that.